An engineer at a pump manufacturer needs sample input for a design-review assistant, and the closest file on his desktop is the specification for an unannounced product. He finished configuring the workspace minutes ago.

That file should stay out of the trial. His workspace uses Enterprise Frontier Safeguards (EFS), a beta feature, on Claude Models on Google Cloud (Anthropic managed), and he picked his bucket under **Sealed Safety Data storage**. Until that bucket selection takes effect, Sealed Safety Data might go to Anthropic-managed storage instead. Test requests in this period must contain no sensitive data, so a made-up pump description is the better prompt.

He continues with test requests alone until 10 minutes after the first new object appears under `safeguards-data/slab/` in his organization's folder of the bucket. If another workspace already feeds that bucket, he asks his Anthropic account team before sending real traffic.